While debugging a connection to his company's ticketing server, a support-tools developer wants to publish a container port so he can poke at the stack with `curl` from his laptop. He also plans to attach a monitoring container to the same Docker network.

Both moves are unsafe in a Docker Compose deployment of an MCP tunnel for Claude Enterprise. The stack's proxy, `mcp-proxy`, performs no authentication of whoever calls it. A process that can reach the proxy can therefore reach every MCP server behind it, the ticketing server included.

Three practices keep other processes away from the proxy:

* The Compose file contains no `ports` entries.
* No other containers join the Docker network that Compose creates.
* The set of people who can run processes on the host is limited.

His port mapping would break the first practice, and the monitoring container would break the second.